Staff at a biotech instruments maker keep switching Claude back on by hand in Slack channels that were never approved. The developer's workaround is a job that reverts their edits every ten minutes, and he assumes any lock would break his own automation too.

Claude Tag read-only mode fits this case. An organization owner turns it on, and it stops people from turning Claude on by hand. It doesn't block API requests, so his approval script, which uses the Claude Tag API (beta, Claude Enterprise organizations only), keeps working. If he later syncs settings from version control, read-only mode also stops most manual changes between runs, though not all of them. One ordering detail matters: the owner turns the mode off before turning off the **Enable Claude Tag in Slack** default, then turns it back on.